Version 2.2.0 of the Python `anthropic` package, 2.2.0 of the Ruby SDK and v2.2.0 of Go's `github.com/anthropics/anthropic-sdk-go/v2` mark the same threshold as 1.2.0 for PHP and for TypeScript's `@anthropic-ai/sdk`, 3.2.0 for Java and 13.2.0 for C# `Anthropic`. These releases and later ones are the ones with SDK support for message threads (beta) on the Claude Messages API. That support consists of the `thread` request parameter, the `thread` option on the tool runner, and the thread helper.